A property manager rarely drafts leases himself. His day goes to looking things up: locating an agreement, seeing where it stands, and rereading what it says. He asks whether Claude can reach that information in PandaDoc, where his company keeps its leases.

The PandaDoc connector, listed in the Claude Marketplace for creating, sending, signing and tracking documents, includes six tools for reading and finding documents:

```
pandadoc_documents_status_get
pandadoc_documents_details_get
pandadoc_documents_summary_get
pandadoc_documents_content_get
pandadoc_documents_list
pandadoc_documents_search
```

As their names indicate, the four ending in `_get` retrieve a document's status, details, summary and content, while `pandadoc_documents_list` and `pandadoc_documents_search` list and search documents. To use them, he connects his PandaDoc account and makes his request in the Claude conversation. One example that PandaDoc's listing gives fits his routine closely: checking which contracts are still waiting to be signed.